Seeing `"third-party"` as a plugin's name in Claude Code's MCP connection telemetry is expected behavior. On the OpenTelemetry event `claude_code.mcp_server_connection`, the `plugin.name` attribute shows that literal string for third-party plugins until `OTEL_LOG_TOOL_DETAILS=1` is set. Built-in bundle plugins and those from official Anthropic marketplaces show their real names. To group events by plugin without revealing the name, use `plugin_id_hash`, a stable hash of plugin name and marketplace. The two attributes are present only when `is_plugin` is `true`, and they reach the organization's monitoring backend but not Anthropic.